**Advice column: "My Haiku agent clicks well but plans badly"**

*Our computer-use agent runs on `claude-haiku-4-5-20251001` through Claude Platform on AWS. Individual steps are fine, but long tasks need better strategy. Must we switch to a bigger model?*

Try the advisor tool first. It is a beta feature (header `advisor-tool-2026-03-01`) that lets your working model, called the executor, consult a more intelligent advisor model during generation.

Your workload matches it. Computer use, like coding agents and multistep research pipelines, consists of many mechanical turns that depend on an excellent plan. I would answer differently for single-turn Q&A, for a pass-through picker where users select their own cost and quality level, or for work that needs the advisor's full ability at every turn.

For a Haiku executor, add an Opus or Fable advisor. Expect to pay more than for Haiku alone and less than for a larger executor. Sonnet users with complex tasks face a different choice: Opus holds total cost similar or lower, and Claude Fable 5.2 gives the biggest quality gain. Results vary by task, so run your own evaluation.

Both `claude-haiku-4-5-20251001` and `claude-haiku-5-5` are supported. So are Opus models `claude-opus-5-6`, `claude-opus-5-5`, `claude-opus-5`, `claude-opus-4-8`, `claude-opus-4-7` and `claude-opus-4-6`; Fable models `claude-fable-5-2`, `claude-fable-5-1` and `claude-fable-5`; Sonnet models `claude-sonnet-5-6`, `claude-sonnet-5-5`, `claude-sonnet-5` and `claude-sonnet-4-6`; and Mythos models `claude-mythos-5-2`, `claude-mythos-5-1`, `claude-mythos-5` and `claude-mythos-preview`. Check that your executor and advisor make a valid pair.

Your platform is covered. The beta is available on Claude Platform on AWS, the Claude API, and Claude Models on Google Cloud (Anthropic managed). It is eligible for zero data retention (ZDR), subject to restrictions on Covered Models: the advisor's output returns in the response and is not stored server-side afterward.